**We want engineers to use their company accounts for Claude Code, give different teams different models, and see usage in our own monitoring. Can one tool cover all of that?**

Claude apps gateway, Anthropic's self-hosted gateway included in the `claude` binary, handles all three. Developers run `/login` in Claude Code and sign in with your corporate identity provider (IdP). The gateway then enforces model access and managed settings according to IdP group, so each team's rules follow its group membership. For monitoring, it emits usage metrics in OpenTelemetry Protocol (OTLP) format to the observability stack that your organization runs. The sign-in is a browser SSO step that a developer approves.